**What makes dynamic filtering fall outside ZDR on the Claude API?**

*Dynamic filtering: part of the web tools, or something with its own retention status?*

It has its own status. Dynamic filtering in the Claude Messages API relies on code execution, and it is eligible for neither zero data retention (ZDR, whether Legacy or the beta Enterprise Frontier Safeguards, EFS) nor HIPAA readiness. Two families of tool versions use it: `web_search_20260209` and later, and `web_fetch_20260209` and later. By default, those versions therefore sit outside ZDR. To switch dynamic filtering off, put this setting on the tool:

```json
"allowed_callers": ["direct"]
```

Don't count on the API to reject the default configuration. Under ZDR, data handled by an ineligible feature falls outside your arrangement and follows that feature's documented retention policy.